# Access audit worksheet for IAM principals on Claude Platform on AWS

Answer these questions for each IAM principal that can reach the Claude Console.

**1. Which statements allow `aws-external-anthropic:AssumeConsole`?**
List every one, wildcards included. A principal is confined to one Console role only when the permission appears solely in a statement conditioned on `aws-external-anthropic:Capability` (`admin` or `developer`). One further allow, such as `aws-external-anthropic:*`, lets the principal pick either Admin or Developer.

**2. Which workspaces do its policies name?**
Access to a specific workspace is granted or denied by ARN, since the workspace is the platform's primary IAM resource. Confirm that each ARN follows this form and ends in a `wrkspc_` ID:

```text
arn:aws:aws-external-anthropic:{region}:{account-id}:workspace/{workspace-id}
```

**3. Which resource pages do its IAM actions cover?**
IAM actions govern a Console page where it reads and writes through the AWS gateway. Record the principal's access for these gateway pages:

- **Files** (uploaded files), **Skills** (Agent Skills), and **Batches** (batch processing jobs), each of which offers viewing and management.
- The Claude Managed Agents pages **Sessions**, **Environments**, **Credential vaults**, **Memory stores**, and **Webhooks**.
- **Agents**, with the exception noted in question 4.

**4. What have you assumed is covered that isn't?**
Any page or part of a page that avoids the gateway sends its requests straight to Anthropic, with no IAM action check. An agent's **Observability** tab, which shows its session analytics, is one such part, even though the rest of **Agents** goes through the gateway. Don't mark that tab as restricted on the strength of an IAM action policy.